A post-production supervisor is vetting a plugin for his team and wants to see which operations it exposes for building a cut, changing it and getting it out. The Claude marketplace listing for Eddie AI names its tools, and several relate to edits and sequences: `create_edit_result`, `create_video_sequence`, `append_to_edit`, `analyze_edit`, `delete_edit`, `crop_segments` and `animate_segments`. For export, the listing names two more, `export_edit` and `export_selects`. These names sit alongside the workflow that the listing describes, in which Claude reads the transcripts and checks the shots while Eddie builds the edit. The finished timeline can be exported to Premiere, DaVinci Resolve or Final Cut Pro, or rendered as an MP4.